SEP-2322 (Multi Round-Trip Requests, created 2026-02-03) identifies the hard step in the older SSE-based elicitation workflow of the Model Context Protocol (MCP) behind a load balancer. An elicitation is a server's request for more information during a tool call. The client's response was a separate request, routed independently of the original call, so it could reach server instance B while instance A held memory and waited. Instance A then had to somehow discover the response delivered to B, which required some sort of statefulness on the server side.